An organization on a Claude Team or Enterprise plan that had already blocked someone from the Claude mobile apps did not have to do anything for that block to reach claude.ai in mobile browsers, push notifications and Claude Duet voice calls. The wider coverage came with the extension of the existing mobile access setting, announced in the Claude changelog on Dec 9, 2026, and no additional setting was created for it.